If a request to Claude Sonnet 5.6 names Claude Sonnet 5.5 or Claude Opus 4.8 as its advisor, it fails with a 400 error, as it does for any unsupported advisor. Replace it with Claude Opus 5, 5.5 or 5.6, Claude Fable 5, 5.1 or 5.2, Claude Mythos 5, 5.1 or 5.2, or Claude Sonnet 5.6 advising itself. Those ten models are all that Claude Sonnet 5.6 allows with the advisor tool, which is in beta.